**Q: We expect our volunteer program to grow. Should I have Claude build for every future role now, or hire a consultant each time we expand?**

Neither is the route Claude Academy recommends in its volunteer management use case. Begin with the core infrastructure for the volunteer roles and numbers you have today. When the program expands, ask Claude for the addition you need, with prompts such as "add materials for [new role]" or "expand the tracking system to include [new metric]", replacing the bracketed text with your own role or metric. Building incrementally, with Claude maintaining consistency, is faster than creating everything at once or hiring consultants for each expansion phase.